**Storing rates in Claude Code and in Cowork: two routes compared**

The Claude for Manufacturing plugin has a storage rule that places commercial rates on "the encrypted/secret side of config." Whether such a side exists depends on where the plugin runs, so the plugin supports two routes: environment variables such as `MFG_LABOR_RATE` and `MFG_BURDEN_RATE`, and a profile route in which the `onboarding` skill records rates for the plant.

| | Environment variables | Profile route |
|---|---|---|
| In Claude Code | Supported, and they serve as the secret side of config | Gives way when the variable is set |
| In Cowork | Not reachable by a plugin | The route that lets rates be stored |
| Where the value sits | The environment that the Claude session runs in | Plain text in the plant's Claude memory |
| Precedence | Wins | Used when no variable is set |

Cowork offers a plugin neither environment variables nor a protected per-organisation store. With no profile route, each quote produced there would block on labor, burden and margin, and each morning report would leave downtime unpriced.

The cost of the profile route is that anyone at the plant with access to that Claude memory can read the rates. The `onboarding` skill states this before it asks for any value.

The repository holds no rates on either route. No part of the plugin writes a rate to a file in the repo, and no skill reads a rate from one. A plant that wants a local file for the environment route can use `.env`, which `.gitignore` covers.

Display limits are the same for both. The readable setup summary and the config profile page give a rate's state, who supplied it and when, and they leave the value out.